**Linux managed file with an unrecognized key and a connection**

`/etc/claude-desktop/managed-settings.json`, Claude Desktop's managed file on Linux, still applies when it holds a key that the installed version doesn't recognize and also sets a connection. Two side effects remain. A device that uses the Enterprise Admin Console goes back to the file's settings at its next launch. Features that need Claude Desktop to read every key of the file, such as automatic deletion of idle sessions, can stay off.